**I work at a telecom company, and a colleague sent me a link to Anthropic's "Building Claude Commerce Agents" webinar. I'm guessing that "commerce" means it's only about retail shopping, so it wouldn't apply to us. Am I right?**

No, telecom is one of the industries it names. Anthropic's on-demand webinar "Building Claude Commerce Agents" was billed as unpacking reference implementations across four industries: retail, travel, telecom and entertainment. Retail is therefore only one of the four. Ali Shazal of Anthropic's Applied AI team is the speaker who goes through those implementations, alongside Anthropic's new blueprints for consumer and merchant agents. Anthropic frames the session around consumer brands and platforms that are moving to respond as AI rapidly changes commerce.